**Decision guide: picking a `tool_choice` value in the Claude Messages API**

The `tool_choice` request parameter governs whether Claude calls one of the tools you supplied. Start from the behavior you want.

| Goal | Type |
| --- | --- |
| Let Claude determine whether to call a tool | `auto` (default) |
| Require a call to one of the provided tools | `any` |
| Require a call to a tool that you name | `tool` |
| Block tool calls | `none` |

The types `any` and `tool` are forced calls, and two checks decide whether they are available.

**Check the model first.** Eight models return a 400 error for a forced call: Claude Fable 5.2, Claude Fable 5.1, Claude Mythos 5.2, Claude Mythos 5.1, Claude Opus 5.6, Claude Opus 5.5, Claude Sonnet 5.6 and Claude Sonnet 5.5. Claude Haiku 5.5 is one model that accepts forcing, and there this value requires a call to a tool named `get_weather`:

```json
{
  "tool_choice": { "type": "tool", "name": "get_weather" }
}
```

**Then check the thinking mode.** Manual extended thinking, set with `thinking: {"type": "enabled"}`, rules out forced calls on every model. Use `auto` in that case and explain in the prompt when the tool applies.

**Decide separately how many calls a response may hold.** Parallel tool use is on by default, so one response can contain several `tool_use` blocks, each a request to run a tool. To switch it off, put `disable_parallel_tool_use: true` inside `tool_choice`. Combined with `auto`, the result is at most one tool call per response, which still allows a response with none:

```json
{
  "tool_choice": { "type": "auto", "disable_parallel_tool_use": true }
}
```